While scoping an AI agent project, a data analyst notices that sales, accounting, and customer service each list the company's offerings differently. His roadmap has no time set aside for fixing that.

Canto hit the same obstacle, CEO Wain Kellum says in Anthropic's customer story about Canto's agents on Claude. What counted as a "product" in Salesforce differed from what it meant in the finance system, and differed again in the support systems. The cause was largely that each vendor uses its own taxonomy, or scheme of categories.

Canto reconciled the conflicting data across Salesforce, finance, and support systems so agents could operate reliably. Kellum's warning is direct: "Agents can't operate reliably on data that disagrees with itself. Most AI roadmaps underestimate this work, so plan for it explicitly."